**`SECOND_REQUEST_DEADLINE_SECONDS = 4`**

`SECOND_REQUEST_DEADLINE_SECONDS` limits when Anthropic's Python sample for Claude Platform Linked billing (Claude Platform OAuth beta) may repeat a lost token refresh, meaning one that might have taken effect. The same request goes out exactly once more, provided no more than 4 seconds have passed since the first. The value must stay under the 10-second read timeout so a timed-out request is never resent. A missed deadline, an unanswered second request, or a non-`200` second status raises `RefreshOnHoldError`, built by `hold_error`, and the stored hold that blocks resending stays.

```python
if lost:
    if time.monotonic() - started > SECOND_REQUEST_DEADLINE_SECONDS:
        raise hold_error(connection_id, "A refresh got no usable answer.")
    try:
        response = httpx2.post(TOKEN_URL, json=request, timeout=REQUEST_TIMEOUT)
    except httpx2.TransportError:
        raise hold_error(connection_id, "Two refreshes got no answer.") from None
    if response.status_code != 200:
        raise hold_error(connection_id, "The second refresh failed.")
```